**Why do stream and list spans show up in my Managed Agents trace?**

*I only meant to send a message to my Claude Managed Agents session, yet the OpenTelemetry trace also shows events.stream and events.list, and every name appears twice. What's making those?*

The Anthropic SDK's session tool runner, the helper that runs your custom tools for the session, lists and streams the session's events. That work appears as the `anthropic.sessions.events.stream` and `anthropic.sessions.events.list` spans. Your call to `sessions.events.send`, whether it carries a user message or a tool result, appears as `anthropic.sessions.events.send`.

The repeated names come from having both SDK tracing and API tracing set up. Each request then has a CLIENT span from the SDK, and its child is a SERVER span of the same name from the API.